**Managing Claude Desktop on 3P without MDM authoring or a bootstrap server**

Some organizations would rather not write their Claude Desktop on 3P (third-party provider mode) configuration in a mobile device management (MDM) system or host a bootstrap server themselves. They can manage the deployment from an Anthropic-hosted console instead, under Anthropic's Commercial Terms of Service. Administrators reach it through **Organization settings** on claude.ai, and its name is the Enterprise Admin Console for Desktop 3P.